**Q: I'm new to how investment firms use AI. What part does Claude play for analysts, according to Anthropic?**

Anthropic's guide "The AI investment firm," in its chapter on front-office research and diligence, describes Claude as the first reader for analysts and deal teams. The scope is their coverage universe, which includes filings, transcripts, broker notes, expert calls, data rooms and the firm's own research history. The material therefore runs from public documents such as filings, through deal materials held in data rooms, to work the firm produced itself. The guide states the outcome of this arrangement as analysts and deal teams being able to cover more names and deals.